**Which bundle and which payment does a credit purchase record refer to?**

Prepaid credits can be bought as a predefined bundle or as a custom amount. For the bundle case, the Claude API compliance feed (`GET /v1/compliance/activities`) can name the bundle in `bundle_id`. The paid purchase itself may be identified as well, by an ID such as "cpur_01HX..." in `purchase_id`. Neither value is guaranteed to be present, since both are optional on the `platform_prepaid_credits_purchased` activity.